**When a gateway lists no usable Claude model for the Office add-in**

Sometimes an Anthropic-format LLM gateway (`gateway_api_format: anthropic`) answers `GET /v1/models` with a list that contains no Claude models. In other cases it lists models but rejects or ignores the test requests that Claude for M365 sends to them. Either outcome usually leads the add-in to prompt the user for a model ID at sign-in. An exception is an account-wide failure, such as a 401 status, a budget limit, or a server error: if no listed model works in that case, an error ends the sign-in.